Nadia, a product manager who also uses Claude Code in the terminal, put a release-notes skill into her `~/.claude` directory. She then opened Cowork, the part of the Claude Desktop app that handles longer agentic work, and couldn't find the skill there.

Cowork doesn't take its skills, plugins, and connectors from the CLI's `~/.claude` directory. It sources them from the Desktop app's own configuration, which syncs through her claude.ai account. To see and manage that configuration, Nadia clicks **Customize** or **Plugins** in the sidebar, where connectors, skills, and plugins are managed in one place. That is where she checks what Cowork has to work with.